**`tls.crt` for an MCP tunnel: issuer and names**

`tls.crt`, with its key `tls.key`, is the proxy's server certificate in a Claude Enterprise MCP tunnel. Under "Your own server certificate", you issue both directly from a self-signed root CA. The certificate names either the wildcard `*.<your-tunnel-domain>` or each route's hostname, such as `docs.abc123.tunnel.anthropic.com`, using the domain from the tunnel's page. Dedicate the CA to the tunnel. Anyone who holds a connect token and can get a certificate for your tunnel domain from that CA can impersonate your proxy.